**Q: Claude Enterprise org, Office add-in, our own OTEL collector. Do the traces say which user it was?**

They do. With Claude Enterprise (OAuth) sign-in, the audit trail that the Claude for M365 add-in sends to your OpenTelemetry collector includes prompts, tool inputs and outputs, and document URLs, plus user identity in three attributes: `user.email`, `user.account_uuid` (the Claude account UUID), and `organization.id` (the Claude organization UUID).

A direct-provider deployment on Bedrock, Vertex AI, Foundry, or a gateway differs: it gets the prompts, tool data, and document URLs, but no Claude user identity unless members sign in through the Enterprise Admin Console.